**MCP tunnel setup broke halfway through another procedure, and a new token got it passing. Do I review the CAs first or go back to what I was doing?**

Go back first. On a Claude Enterprise MCP tunnel, finish whichever install or procedure setup interrupted, then have an Owner revoke the setup token.

The timing of the certificate authority (CA) check depends on your case. If setup added a CA, or your procedure goes on to serve a new certificate, check the tunnel's CAs after that certificate is being served. In any other case, check them straight away.

One more item follows: see whether you should switch to a CA that setup added. Skip that if the thing setup interrupted was a CA replacement. Research preview tunnels follow this only on release 3.0.0 or later.